A real estate agent looks at the first draft of her monthly newsletter and finds it close but wrong in places. The opening runs too long, and the new listings sit too far down. She wants to fix these points and check the result before sending anything.

She made the draft with the Constant Contact app for Claude, which is built for this kind of revision. When an email is not quite right, the user gives feedback in chat, makes edits and previews again. She can write that the opening should be shorter and the listings should come first, then look at the new preview. The cycle of feedback, edits and preview repeats until the email is exactly what she wants, and sending comes afterward through a Constant Contact account.